**`ENABLE_TOOL_SEARCH` on a self-hosted runner**

`ENABLE_TOOL_SEARCH` is the environment variable that controls MCP tool search in Claude Code. Set it in the environment of a self-hosted runner, the process that executes cloud sessions on your infrastructure, and it governs every session that runner spawns, because sessions inherit the runner's environment. Self-hosted environments are in public beta on Team and Enterprise plans.